Worried about clutter, Henrik starts drafting a nightly job to remove the small Secrets that appear with each agent sandbox in his GKE namespace. He noticed that `cma-dispatcher` has no permission to delete Secrets and concluded that nothing ever removes them.

These are nonce Secrets. On the direct path (`-claim-mode direct`), the dispatcher creates a Sandbox for a CMA session and writes a Secret with a fresh nonce, which the pod presents to prove its identity. The dispatcher holds only `create` on Secrets, so it cannot clean them up itself. Each nonce Secret instead has an ownerReference to its Sandbox and is garbage-collected through that reference. When the Sandbox is deleted, its nonce Secrets go with it.

One case can look like a leak: each re-arm after a dispatcher restart leaves the Sandbox's earlier nonce Secret in place until the Sandbox itself is deleted.